A junior associate has to hand a partner a memo on marks that resemble a client's proposed name. The partner will check every entry, so each mark in the memo needs an identifier that can be traced to an actual filing.

The GleanMark plugin for Claude supplies that trail. According to its marketplace listing, results "cite real USPTO serial and registration numbers and link back to gleanmark.com." The plugin draws on live access to the U.S. trademark record, which the listing puts at over 14 million USPTO filings.

The associate asks Claude, with GleanMark added, whether the proposed name is already taken in the client's category. She copies the cited serial and registration numbers into her memo beside each mark and keeps the gleanmark.com links with them. The partner then has a number to look up and a link to follow.